Status 409 from the Claude Admin API's IP allowlist endpoints (beta) comes with one of two codes in `error.details.error_code`, and each needs a different response. `ip_allowlist_version_mismatch` means the `ip_ranges_version` you sent doesn't match the stored list, so read the list, apply your change to it, and send it again. `ip_allowlist_busy` means another change to the organization was in progress, so wait a few seconds and resend the request.